A language-learning company writes long graded readers and splits traffic among Anthropic, Google Cloud and Microsoft. It wants one allowlist of models that can finish a cut-off story in a follow-up request.

That capability is Resumable Messages, in beta on the Messages API with the header `resumption-2026-10-08`. One list covers the Claude API, Claude Models on Google Cloud (Anthropic managed and Google managed alike) and Microsoft Foundry (hosted on Anthropic):

* Claude Opus 5.6, 5.5, 5 and 4.8
* Claude Sonnet 5.6, 5.5 and 5
* Claude Haiku 5.5
* Claude Fable 5.2, 5.1 and 5
* Claude Mythos 5.2, 5.1 and 5

The allowlist shouldn't be reused elsewhere. Microsoft Foundry (hosted on Azure), Amazon Bedrock and Claude Platform on AWS each support fewer models.